Automating tasks is only part of what AI changes in a company, in Anthropic's view. Organizations that become AI-first are said to reach better decisions more quickly, to run experiments continuously, to surface insights hidden in decades of institutional knowledge, and to make a power user of every employee. The argument appears in the chapter "Your AI transformation starts today" of Anthropic's Enterprise AI Transformation Guide.